An error handler in a fitness-coaching app looked like a neat patch: on a 400 about earlier reasoning, copy the history, remove the `thinking` blocks from the copy, and retry. The retry succeeds. The user's next message triggers the same 400, and so does the one after.

The 400 comes from the prefix check of preserved thinking on the Claude API, which refuses a `thinking` block when the conversation before it was edited. The handler cleaned a temporary copy while the stored chat kept the refused blocks, so every later turn re-sends them and fails again for the rest of the conversation.

A strip has to be deterministic and recorded. The app saves the removal with the conversation and builds every later request from that saved state, so exactly the same blocks are absent each time.